**Which Claude hostnames are getting P-384 certificates?**

*I maintain the network config for my team. Only the API endpoint is changing certificates, right? I wasn't planning to look at anything else.*

Three hosts are affected, not one: `api.anthropic.com`, `platform.claude.com`, and `claude.ai`. The TLS certificates for all of them are changing to P-384 keys. Most clients need no changes, but two things deserve attention now. First, confirm that your client, or the proxy it connects through, supports P-384. Second, search your configuration for certificate pins, meaning settings that trust only one specific certificate. Remove any pin on a leaf certificate or an intermediate certificate for these hosts. A request to `https://code.claude.com/docs`, which uses P-384, lets you test support.